**Q: I'm pretty new to computer vision and have a big pile of images to label. Am I right that the Roboflow plugin for Claude has tools for both annotation and automatic labeling?**

Yes, the Roboflow plugin's listing in the Claude marketplace names tools of both kinds. Four of them deal with annotation: `annotation_batches_get`, `annotation_batches_list`, `annotation_jobs_create` and `annotations_save`. Two more deal with auto-labeling: `autolabel_start` and `autolabel_job_get`. One detail is easy to miss in the names: three of the annotation tools start with the singular `annotation_`, but `annotations_save` uses the plural. The plugin connects an AI agent such as Claude to Roboflow, and the listing says that a connected agent can manage datasets and train models.